**Is there a short checklist for evaluating each new Claude product as an Enterprise admin?**

There is, and it has three questions that you re-run for every new product in your Claude Enterprise deployment:

1. Who gets it?
2. What does it carry?
3. Does it move risk?

The first is about access, the second about the product's own settings, connectors and grants, and the third about any new reach it gives Claude.

One edge case falls outside the list. A genuinely new kind of product, meaning one that works somewhere your existing controls do not currently look, can add a question of its own. Agent surfaces did this when they added task-scoping to spend guidance. The three questions cover everything else.